Roughly 71% is the score that Anthropic's StockPilot workshop predicts for its original inventory agent across 12 eval tasks. The expected weak spots are F1, the daily low-stock sweep (FAIL, wall budget); F2, the promo reorder with forecast (FAIL, "confidence stated qualitatively"); F3, the batch low-stock alerts (PASS-SLOW); and R2, which usually fails. Participants reproduce this without deploying anything, in a local run of about 9 minutes on the raw Messages API, by entering `uv run evals --agent before`.